Yusuf shortens verbose build logs before Claude Code reads them and wants the auto mode classifier told that the text is a summary. He planned one script for each job.

Both jobs belong in a single `PostToolUse` hook response. When a `classifierContext` note (Claude Code v2.1.236 or later) describes output being replaced with `updatedToolOutput`, the hook returns the two fields together, as in this `Bash` case:

```json
{
  "hookSpecificOutput": {
    "hookEventName": "PostToolUse",
    "classifierContext": "This output is a summary of a longer build log.",
    "updatedToolOutput": {
      "stdout": "Build succeeded",
      "stderr": "",
      "interrupted": false,
      "isImage": false
    }
  }
}
```

Claude Code then drops the note if the rewrite is rejected or another hook's rewrite replaces it. A note returned without a rewrite is delivered even when another hook rewrites the output, so in Yusuf's two-script plan the note wouldn't be tied to his summary.